Priya builds a small polling tool that runs inside Zoom meetings for a nonprofit. Her board calls often include outside advisors who have never approved the tool, and she wants a reference on what to do when they open it.

One exists in Anthropic's knowledge-work-plugins GitHub repository. The Zoom plugin, kept in the repository's partner-built folder, is a Claude plugin for planning, building and debugging Zoom integrations. Its zoom-apps-sdk skill includes a Guest Mode example at `partner-built/zoom-plugin/skills/zoom-apps-sdk/examples/guest-mode.md`.

That file covers how to handle unauthenticated meeting participants who haven't authorized a Zoom App. Priya can read there about the three authorization states, code for detecting which state a participant is in, code for prompting authorization, a tiered UI pattern, and the setting that lets hosts require authorization.